To get a list of what needs fixing after upgrading the Anthropic Python SDK from `0.x` to v1, a developer can have a tool report the broken code instead of searching by hand. Almost all of the breaking changes in v1 show up as type errors once the new version is installed. Running a type checker such as `mypy` or `pyright` therefore produces a checklist for the migration, and it is worth doing even for projects that usually skip type checking.